**Two MCP servers I connect to both list `skill://refunds/SKILL.md`. URIs are supposed to be global, so can I deduplicate these?**

Don't merge them, because they are two unrelated skills. In the Model Context Protocol (MCP) Skills Extension proposal (SEP-2640, Final status, created 2026-04-23), a skill URI is scoped to the server that serves it, and nothing stops two servers from using the same one. An MCP-served Agent Skill is identified by the host's identity for the originating server together with the skill's `uri`.

Hosts MUST preserve both halves wherever a skill is recorded or addressed. That covers the skill registry, persisted user approvals, the cache, and any tool or path through which the model reaches the skill. Hosts MUST NOT key any of these on the `uri` alone.